**How does the scope of a customer-managed key differ between Claude Platform and Claude Enterprise?**

The unit of coverage differs. On Claude Platform, setting up a customer-managed encryption key (CMEK) takes three stages: you add the key to the organization's **Encryption keys** list, you verify it, and then you attach it to a workspace as a separate action. Adding and verifying the key doesn't attach it to any workspace.

Claude Enterprise works at the organization level. CMEK there applies to the entire organization, and the organization can add only one key. Because adding it turns off or changes some features for every user, try it in a separate organization first. On both products the final step, attaching on Platform or adding on Enterprise, can't be undone.